An editor at a textbook publisher has written up two sets of house guidance and wants to package them for colleagues who use Claude Code. She has no need for shortcuts to type or automatic event checks.

For her, the skill-focused pattern fits. The plugin-structure skill in Anthropic's plugin-dev plugin, found in the claude-plugins-official repository, describes it as a plugin providing only skills. It has the manifest at `.claude-plugin/plugin.json` and a `skills/` directory at the plugin root. Inside `skills/`, each skill gets its own subdirectory with its own `SKILL.md`. The skill's example uses these paths:

```
skills/skill-one/SKILL.md
skills/skill-two/SKILL.md
```

Claude Code finds skills by scanning `skills/` for subdirectories that contain `SKILL.md`. The editor would create one kebab-case folder (lowercase with hyphens) per set of guidance and skip `commands/`, `agents/` and `hooks/` entirely.